**ngrok is unsupported for Inference hooks**

ngrok and similar tunnel services count as reverse-tunnel hosts, and Claude Enterprise Inference hooks don't support them as endpoints. Anthropic's network policy blocks these hosts. The restriction has no exception for trial runs, so a tunnel shouldn't be used for testing either. The AI security server, which receives verdict requests and answers allow or deny, should be hosted on a domain that you control.